A memory store that has been archived in Claude Managed Agents blocks writes, and it stays archived, since no unarchive exists. The effect differs by session. A new session can't reference the store at all. An existing session continues to run, but what it writes does not reach the store. A production memory store should consequently not be archived as cleanup; archive or delete it only when the user explicitly asks.